A manager of a small analyst team watches his people lose their weeks twice over: first sorting through alerts that turn out not to matter, then assembling reports by hand. He wants to know what relief has been measured elsewhere.

According to the Cogent case study on claude.com, Cogent, a cybersecurity startup that builds agents with Claude, reduced the vulnerability noise requiring human review by 90%, which frees teams to focus on findings that need attention. The study also reports more than 40 hours per month reclaimed from manual reporting. It states the basis of that figure in two ways: its summary gives 40+ hours per month per enterprise customer, while its results paragraph says individual analysts reclaimed more than 40 hours per month. Anyone quoting the number should note which version is meant.